# Troubleshooting: the Claude for M365 chat history list is empty

**Symptom.** A user opens the Claude for M365 add-in in an Office app, and conversations they remember are not listed.

**Background.** A missing conversation is often filtered out rather than deleted. The list shows only conversations whose user identity, organization, and originating Office app match the session in use, even when several installs of the add-in share one browser store.

**Check these causes:**

1. **A different Office app.** A conversation started in Word is stored against Word and does not appear in Excel's list.
2. **A different device.** Storage is per device and does not sync, so the same person opening the add-in on a second computer sees no conversations.
3. **An organization change.** After a change such as joining or leaving a team plan, earlier conversations remain on disk under the previous organization but are no longer listed.
4. **A new connection.** In a third-party platform deployment without a Claude account sign-in, the connection is an extra key: the gateway URL, Foundry resource, Google Cloud project, or AWS account. Earlier conversations return when the earlier connection is used again. While hidden, they still count toward the 50 each app keeps, so the oldest are deleted as new ones are saved. Signing out to change the connection deletes Outlook conversations.
5. **A switch of sign-in mode.** Moving between a Claude account sign-in and a third-party platform, in either direction, leaves earlier conversations on disk under the previous identity, where the add-in has no path to reach them. A move from a third-party platform to the Enterprise Admin Console is the exception and follows its own rules.

A mode change deletes nothing in Excel, PowerPoint, or Word, though Outlook conversations can be deleted.